A missing readable label on a Claude Enterprise skill usage row has more than one possible cause. The row's `skill_name` may already be a display name. The skill may come from an Anthropic-provided plugin, for which names are not resolved. The organization skill or plugin may have a name that cannot be found anymore, for example after deletion. The organization may not have display-name resolution enabled. Each cause, like the withholding of members' own skill names, produces a null `skill_display_name` in the beta Get Skill Usage response at `/v1/organizations/analytics/skills`.